**Geo enums and two beta additions from 2026-09-15 in the Anthropic TypeScript SDK**

Workspace data-residency geo fields received enum types in the Anthropic TypeScript SDK on 2026-09-15, the date of release 0.126.0. Two beta features shipped beside them. One was compaction support, made up of a compaction parameter and compaction blocks that are signed. The other was a new kind of entry in `input_transformations`, named `thinking_mismatch_allowed`.